`EnterWorktree` is a Claude Code built-in tool for moving into a git worktree. It works in one of two ways: it creates a new, isolated git worktree and switches into it, or it switches into a worktree that already exists. Its counterpart for leaving a worktree session is `ExitWorktree`.